**A retry timed out after a refusal in one of our Claude message threads. We resent it and now the token is rejected. It's been under a minute!**

The timeout probably consumed it. For fallback credit (beta), a refusal in a message thread returns a single-use token, and a failure such as a timeout can use it up without telling you. Once a single-use token can't be used, you get a 400 error or the reason `expired`, even with time left in the 5 minutes, and redemption isn't possible.

Check the shape of the retry as well. A continue request can't redeem a token. The retry must either create a thread or use none, and it has to include the whole conversation along with the `system` and `tools` in effect.